# Runbook: Claude Code turns fail after long thinking through the Claude apps gateway

**Scope.** Follow this when the gateway's upstream (its configured model provider) is not `provider: anthropic` and the proxy log shows one or two requests of about 12.5 minutes, then a series of `504` errors. An upstream with `provider: anthropic` has its own procedure.

**Reproduce.** Ask an affected developer to trigger the failure with a debug file:

```bash
claude --debug-file ./claude-debug.txt
```

**Confirm.** Look in `claude-debug.txt` for:

```text
Error streaming, falling back to non-streaming mode: Stream idle timeout - no chunks received
```

Where `CLAUDE_CODE_DISABLE_NONSTREAMING_FALLBACK` is already `1`, no requests without streaming occur and the turn stops at `API Error: Stream idle timeout - no chunks received`. Apply the same fix.

**Fix.** Raise `CLAUDE_STREAM_IDLE_TIMEOUT_MS` in a gateway policy, choosing a value that outlasts your longest thinking pause, or `1800000` if you don't know it. Add the `env` entry in `gateway.yaml` to each policy that already delivers Claude Code settings to those developers, under the `code`, `cli`, or `settings` key it already has:

```yaml
managed:
  policies:
    - match: {}
      cli:
        env:
          CLAUDE_STREAM_IDLE_TIMEOUT_MS: "1800000"
```

By default, the first policy that delivers settings turns off most MDM and `managed-settings.json` settings, so review that before adding one. Restart the gateway, then have developers restart Claude Code.

**Avoid.** Don't settle for a longer proxy timeout. Requests without streaming keep failing whenever a reply outlasts Claude Code's own wait, which defaults to 300 seconds.